# How to handle long-running tool calls with the wait tool (Claude beta Messages API)

Some tool calls take longer than one request-and-response cycle. The beta Messages API (`POST /v1/messages`) covers this case with the wait tool, `BetaWaitTool20261101`, which the model calls when it has nothing left to do until a running tool call produces a result.

**1. Declare the tool at the start.** Put it in `tools` on the conversation's first request, so that the tool list does not change midway:

```json
{"type": "wait_20261101", "name": "wait"}
```

The declaration becomes mandatory for any request whose `messages` contain a `tool_result` with a `status` of `running`, or a later result for that same call.

**2. Do the waiting yourself.** A `wait` call does not make the API pause. Your application holds off and decides when the next request goes out.

**3. Pick the moment to resume.** Send the next request as soon as one of these is true:

- A result is ready.
- The `timeout_seconds` in the `wait` call's input, if it has one, has passed.
- The `max_wait_seconds` that you set on the tool declaration has passed.

**4. Build the follow-up request.** It carries two kinds of `tool_result` block. One answers the `wait` call itself. The others deliver each result that is ready, and every one of them uses the `tool_use_id` of the call it belongs to.

Suppose a data export is still running when the model calls `wait`. When the export finishes, the next request holds two `tool_result` blocks: one for the `wait` call and one with the `tool_use_id` of the export call.